**Side-by-side views that never open**

On a fresh Linux laptop, Ingrid asks Claude to show each of its helpers in a separate section of the terminal, and none appear. Her colleague Omar sees the same symptom in iTerm2.

Both are requesting split panes for a Claude Code agent team, the experimental feature enabled with `CLAUDE_CODE_EXPERIMENTAL_AGENT_TEAMS=1`, where a lead session coordinates other instances called teammates. When split panes were explicitly requested and teammates don't show up, the terminal tooling is the thing to check. On macOS, Linux or WSL, tmux must be installed and available in PATH. Ingrid tests this with:

```bash
which tmux
```

Omar has two things to verify for iTerm2: that the `it2` CLI is installed, and that the Python API is enabled in iTerm2 preferences.